**I picked one of my existing agents in the Claude Console's Create session dialog, expecting to attach my tunneled MCP server to it. Where's the option?**

That dialog box can add MCP servers only to a new agent, so an existing agent won't work for this. Open the **Agent** dropdown menu, select **Create new agent**, and type a name in the **Name** field. You can then add the tunneled server under **MCP servers** by choosing your tunnel and entering its subdomain and path.

The Console saves the new agent when you click **Create session** at the end, and opens the Claude Managed Agents session. A tunneled server is one in your private network reached through an MCP tunnel, a Claude Platform feature in research preview.